The `result` object on `workflow_run.status_ended` gives the outcome of a dynamic workflow run in Claude Managed Agents (beta), and handlers switch on its `type` before anything else. `completed` means the workflow finished, which isn't a sign that the work passed. `stopped` means the agent stopped the run or the session was archived, and the event doesn't say which. `error` means the run couldn't finish. More values can be added, so an unknown `result.type` should be treated as a run that ended some other way.